**Security review flagged "images from MCP servers" as an injection vector. They're only pixels. Is this a real concern?**

Your reviewers are right. Pixels can show words, and an image returned by an MCP server can contain text written to steer Claude. This is indirect prompt injection: the steering arrives through tool output instead of from your user.

Timing makes it serious with the Claude API's MCP connector. When you enable tool images with the `mcp-client-2026-11-21` beta header, an image reaches Claude before your application code has any chance to examine it. By the time you find the picture in the `mcp_tool_result` block of the response, Claude has already received it. The precaution therefore applies earlier, when you choose what to put in `mcp_servers`: connect only MCP servers that you trust.